**Why Claude gets no file-change notice or skill list in a bare session**

In a Claude Code session running with `--bare` on v2.1.286 or later, nothing informs Claude that a file it previously edited has since changed on disk. The list of available skills doesn't reach it either, and that covers skills from a folder added with `--add-dir`. Both pieces of information are delivered by system reminders, the notes that Claude Code would otherwise attach to prompts and tool results, and bare mode omits them.